**Q: Must I buy a certificate for the proxy before deploying a Claude Enterprise MCP tunnel, and renew it by hand?**

A typical install takes care of both jobs through its `setup` component. That component creates the server certificate for the proxy, `mcp-proxy`, along with the certificate authority (CA) that signs it. Using a setup token, it then adds the CA to the tunnel, which is what allows Anthropic to verify the certificate. Renewal happens on scheduled runs of `setup`.

For this work `setup` relies on the tunnel certificate API, which is in beta, unless you choose to supply your own certificates. Even with scheduled renewal, keep track of expiry dates for the tunnel's certificates and tokens.